The Working Session is the Model Context Protocol (MCP) Governance Working Group's monthly meeting, 60 minutes long, used for doc work, member coordination and scheduled deliberation. Its invites come from a project account, which lets any attendee start the session and record it. When agenda items are known, Leads post the agenda in the `#governance-wg` Discord channel at least 48 hours beforehand.